The `region` variable in `customer-bucket-setup.tf`, the Terraform file that builds a customer-held Amazon S3 bucket for Enterprise Frontier Safeguards (EFS) on Claude Platform, names the AWS region of the bucket. A precondition on the bucket resource compares it with the region of the AWS provider:

```hcl
condition = local.provider_region == var.region
```

When the two disagree, the apply halts and nothing changes. Give `AWS_REGION` and `region` the same value. On a repeat apply, that is the region used earlier. On a first apply, it is the region in the Claude Console's command, or `us-east-1`, Anthropic's recommendation, if you have no such command.